As software development becomes more accessible, less experienced engineers will generate more AI-written code, according to Semgrep co-founder Drew Dennison, who asked how that code can be kept secure. His answer was to place security tools directly inside the AI's generation process. One result is a way for an AI assistant such as Claude to check its own generated code for vulnerabilities before handing it over. The cybersecurity company Semgrep, a Claude customer that envisions AI both creating software and securing it, built this capability as an open-source Model Context Protocol (MCP) tool.